`group_type` is an optional query parameter of the Claude API's beta List Workspace Rate Limits endpoint, `GET /v1/organizations/workspaces/{workspace_id}/rate_limits`. It filters the returned entries by the type of rate-limit group and has six possible values: `batch`, `files`, `model_group`, `skills`, `token_count` and `web_search`. The request below keeps only entries of the `model_group` type.

```bash
curl "https://api.anthropic.com/v1/organizations/workspaces/$WORKSPACE_ID/rate_limits?group_type=model_group" \
    -H 'anthropic-version: 2026-10-21' \
    -H "Authorization: Bearer $ANTHROPIC_API_KEY"
```